**Why Claude got a file path when a tool returned a picture**

If a custom tool sends back a picture and Claude ends up with a text path to a saved file, the format was outside the set delivered visually. The Claude Agent SDK writes such images to disk and passes along only their location. For Claude to see the picture as visual input, the handler's `image` block must contain one of four formats: WebP, GIF, JPEG, or PNG.